# Two kinds of 404 on the Compliance API's local session endpoints

The Claude Compliance API calls a session local when it runs on a user's machine and remote when it runs in the cloud. The local session endpoints can return two different 404 responses. Both have the type `not_found_error`, and the message text is the only thing separating them.

The first, `Local session not found.`, concerns one session. `GET /v1/compliance/apps/sessions/local/{session_id}` and `GET /v1/compliance/apps/sessions/local/{session_id}/messages` both return it, with identical wording for four situations:

- The session is outside the organizations the key can read, including a session under another parent organization.
- No such session ever existed.
- Zero data retention is in effect for the session.
- All of the session's activity is older than the retention period that applies to the organization that ran it.

Nothing in the message reveals which situation holds. The response also has no transient form. A remote session can sit in a provisioning status called `pending`, during which its messages endpoint returns 404 until the session starts. Local sessions have no such state, so there is no startup period to wait out.

The second message, `Local sessions are not available.`, concerns the endpoints. It appears while the local session endpoints are unavailable to your parent organization, and the list endpoint returns it too. The session ID plays no part in it. No key, scope, or setting on the customer side changes the outcome, and the condition can be temporary, which makes it the opposite of the first message where retrying is concerned.